**Q: What are the enforcement styles I can pick in ip-legal, and how do they differ?**

Part 4 of the cold-start interview in the ip-legal plugin (anthropics/claude-for-legal), "Enforcement posture" (2-3 minutes), asks where your practice lands when you see an apparent infringement, such as a knockoff mark or a copied image. It offers three postures:

- **Aggressive:** you send cease-and-desist letters early and are willing to file.
- **Measured:** you start with a soft letter or outreach and escalate only if ignored or if commercial impact is real.
- **Conservative:** you assert only when filing is probable and the business has signed off on the fight.